**`cache_creation_input_tokens` and `cache_read_input_tokens`**

The fields `cache_creation_input_tokens` and `cache_read_input_tokens`, found in the `usage` of a Claude response, reveal when prompt caching was skipped for content that is too short. If the content marked for caching is under the model's minimum length, both are 0. Checking them matters because Claude returns no error in this case and simply processes the content without caching. The minimum varies by model, and for Claude Haiku 4.5 it is 4,096 tokens.